**Matching your style and focusing your review in Cowork**

Suppose you want a debrief brief that is laid out and worded the way you prefer, and you also want to know which parts to check first. Claude Cowork takes its structure and voice from a sample placed in the folder it's working in, so supplying an example to match handles the first goal. The second is met by asking Cowork to flag uncertainty, using this addition to the prompt:

```
flag anything you're not confident about
```